**Constructors on `BetaManagedAgentsEventParams` (Rust SDK)**

`BetaManagedAgentsEventParams` lives in `anthropic::types::beta::sessions::events` and represents an event that a Rust client sends to a Claude Managed Agents (beta) session. `user_message(text)` makes a user turn. `user_tool_confirmation(id, decision)` answers a tool call that is paused for approval. `user_custom_tool_result(id, output)` returns the output of a custom tool, which is a tool that the client's own code runs.

```rust
use anthropic::types::beta::sessions::events::{
    BetaManagedAgentsEventParams as UserEvent,
    BetaManagedAgentsUserToolConfirmationResult as Decision,
};

let turn = UserEvent::user_message("Fix the failing build");
let answer = UserEvent::user_tool_confirmation(&call.id, Decision::Deny);
let result = UserEvent::user_custom_tool_result(&call.id, output);
```